Lift-ticket reports at a ski resort are about to be automated. The developer's draft begins by trying to launch a task, and he finds that the call wants two identifiers he does not have yet.

Those identifiers come from earlier steps in Claude Managed Agents (beta). A session is a running agent instance inside an environment, so `client.beta.sessions.create` points at both by ID. Create the agent (model, prompt, tools) and the environment (the sandbox) first. In the Python SDK, with `client = Anthropic()`:

```python
agent = client.beta.agents.create(
    name="Report Writer",
    model="claude-opus-5-6",
    system="You write clean reporting scripts.",
    tools=[{"type": "agent_toolset_20260401"}],
)
environment = client.beta.environments.create(
    name="reports-env",
    config={
        "type": "cloud",
        "networking": {"type": "limited", "allow_package_managers": True},
    },
)
session = client.beta.sessions.create(
    agent=agent.id,
    environment_id=environment.id,
    title="Lift-ticket report",
)
print(session.id)
```

The argument names differ: `agent` for one, `environment_id` for the other. The call also passes a `title`, and `session.id` holds the new session's ID.